Ad data from Meta Ads (Facebook Ads), Google Ads, TikTok Ads, LinkedIn Ads, Microsoft Ads (Bing) and Amazon Ads can be queried in Claude through one plugin. The same plugin reaches Google Analytics 4, Google Search Console, Google Business Profile and Google Merchant Center, along with Instagram, Facebook Pages, YouTube, TikTok, LinkedIn Pages, Pinterest and Snapchat. That plugin is Windsor.ai, and these platforms appear in its Claude marketplace listing as data a user can query.